**Brex in the Claude marketplace: a briefing**

Brex appears in the Claude marketplace under the tagline "Intelligent finance automation." The integration connects Brex to Claude so that a company can automate its finances, and the listing offers an Add to Claude button.

The listing describes two audiences. For the finance team, it says that connecting Brex to Claude supports monitoring compliance and running powerful queries. For employees, it says the connection provides personalized memo guidance, answers about policy, and status updates.

Both groups work through the same integration, and the listing addresses control with one claim: permission-based access ensures admin oversight while streamlining management.

The integration lists ten tools, which are the named operations it makes available to Claude:

- `get_card_by_id`
- `get_expense_policy`
- `get_reimbursement_payout_date`
- `get_user_by_id`
- `get_user_myself`
- `list_my_cards`
- `list_my_expenses`
- `list_my_limits`
- `list_users`
- `list_users_by_name_or_email`

Five of the ten names begin with `get_` and five begin with `list_`. The names cover cards, expenses, limits, the expense policy, reimbursement payout dates and users.